**I opened some files in Anthropic's legal plugin and keep seeing things like `~~cloud storage`. Is that a typo?**

It is deliberate. In the files of the Legal Productivity Plugin, which lives in Anthropic's knowledge-work-plugins GitHub repository, a term written as `~~category` is a placeholder. It stands for whatever tool the user connects in that category. When a plugin file says `~~cloud storage`, it might mean Box for one legal team, Egnyte for another, or any other storage provider that has an MCP server. The double tilde tells you that the file is naming a kind of tool, and the product the user has connected fills that role.